**I'm an Owner on a Claude Team plan. I added a vendor's connector for our organization and wasn't offered "Continue with Claude", though they say they support it. Did I miss something?**

That is expected on the Team plan. Claude's **How do you want to sign in?** dialog box doesn't appear when an Owner adds the connector for the organization. It appears when a member first connects the connector, and again when that member retries an unfinished first sign-in.

Members see it on claude.ai or in Claude Desktop, where they can pick **Continue with Claude** or **Use a different login**. The Claude mobile apps don't show it. Signing in to a connector with Claude is a beta feature, meant for remote connectors with a Verified listing in the Connectors Directory.